**Just checking before I write this integration: on Claude Platform on AWS, I refer to my AWS bucket by its ARN rather than an `estrg_` ID, correct?**

Yes. On Claude Platform on AWS, External Storage (a bucket registered from your organization's own cloud account through the beta API) that lives on AWS is named by its bucket ARN:

```
arn:<partition>:s3:::<bucket_name>
```

Responses return that ARN as the storage's `id`, so you can reuse the `id` you receive. If a request sends the `estrg_` ID of AWS storage instead, it is refused with HTTP 400 and the error code `invalid_storage_arn`.